A Docker registry password or a package manager's token doesn't reach AWS on a host listed in the **Allowed hosts** of an AWS connection in Claude Tag's federated agent access. Agent Proxy, which applies the connection's credential to the requests it covers, substitutes an AWS signature for either one. Under this current behavior, which may change, two things fail on those hosts: Docker login to an Amazon ECR registry, and the use of AWS CodeArtifact from package managers like npm and pip.